**I'm new to sales, so bear with me. Why does Tome's Claude-based assistant care so much about a prospect's strategic initiatives?**

Because Tome treats those initiatives as the sign of whether the prospect needs what a rep is selling. Tome executive Sarin Devraj explained it this way in Anthropic's case study: "At the end of the day, what signals whether a company needs your product is their overall strategic initiatives happening at that business." The case study says that Claude's insights let reps reach out with messaging relevant to the account's most pressing priorities, and it rates this relevance as more important than the speed gained from automating the research.